`max_content_tokens` sets a token limit for content retrieved by Claude's web fetch tool, the tool that reads webpages and PDFs from URLs. Its job is to protect against inadvertently fetching large content that would consume excessive tokens. The right value depends on the application's use case and budget. Two Claude Platform products support it: the Messages API, where it goes on the `web_fetch` tool in the request's `tools`, and Managed Agents, where it goes on the agent toolset's `web_fetch` entry.